**Q: The EFS bucket is KMS-encrypted, so I assume other admins in that AWS account can't read what's inside. Correct?**

No, some of them can. With customer-owned storage for Enterprise Frontier Safeguards (EFS, in beta), your workspace's Sealed Safety Data sits in an Amazon S3 bucket in your AWS account. Two groups of people in that account can reach it: anyone who can create IAM roles, and anyone with wide Amazon S3 and AWS KMS permissions.

Those people can read your Transcripts and Safety Case files, delete files, and cut off Anthropic's access to the bucket. Keep this in mind when other teams work in the account or when it holds more than one bucket. Anthropic recommends a dedicated account that holds only this bucket.